**Side effects of linking on other Anthropic programs**

*Long-time platform admin. Before I connect our employee organization to the customer-traffic one for Enterprise Frontier Safeguards, does the link cost us anything elsewhere, program-wise?*

It can. Linking an internal organization (your staff's separate Claude organization) for Enterprise Frontier Safeguards (EFS, in beta) may rule out some access levels of the Cyber Verification Program (https://support.claude.com/en/articles/14604842). If your company plans to apply for one of those levels, talk to your Anthropic account team before you proceed. Timing matters because the link between the two organizations can't be undone, and that is true whether you create a new internal organization or link an existing one.